When a total in a consolidated plant dataset looks wrong, someone has to work out whether an identifier cleanup or a bug caused it, and an unrecorded cleanup looks exactly like a bug. Only a log can separate them. The data quality report therefore lists every rule that fired, with a count of affected records and a before-and-after example. This logging requirement is the second hard rule in `join-keys.md`, a reference of the `data-consolidate` skill in the Claude for Manufacturing plugin.